An analytical chemist changes the injection volume and detector wavelength between method trials and wants the converted data to record exactly what was dialed in for each measurement.

The Field Classification Guide from the instrument-data-to-allotrope skill in Anthropic's bio-research plugin states the rule for the Allotrope Simple Model (ASM): a configurable instrument parameter that affects measurement goes in `device-control-aggregate-document`. In the guide's hierarchy that document sits inside each measurement document, so each measurement carries its own settings. The guide's fields and example values are:

- injection volume: `sample-volume-setting`, 10 µL
- wavelength: `detector-wavelength-setting`, 254 nm
- temperature: `compartment-temperature`, 37°C
- flow rate: `flow-rate`, 1.0 mL/min
- exposure time: `exposure-duration-setting`, 500 ms
- detector gain: `detector-gain-setting`, 1.5
- illumination: `illumination-setting`, 80%

Both of the chemist's adjustments are configurable and affect the reading, so they map to `sample-volume-setting` and `detector-wavelength-setting`.